**Q: I thought MCP Apps could only show up as a small box in the Claude chat. Is that it?**

There are more placements than that. An MCP App, an interactive interface within Claude's conversational flow, can appear in these display modes:

* Inline in the conversation, as a card
* Inline in the conversation, as a carousel
* In a side panel beside the conversation
* Full screen

Each placement suits different content and carries its own constraints, so choose according to what your app shows. An inline card works for a brief status update, for example, while a carousel works for a set of comparable items. Keep in mind that the side panel isn't available in every organization or conversation.